Mei is turning her team's reusable Claude Code prompts into one consistent set. Some are folders and some are single files, and she needs to know which options each header may carry.

A skill, stored at `skills/<name>/SKILL.md`, reads YAML frontmatter at the top of the file and accepts `name`, `description`, `when_to_use`, `argument-hint`, `arguments`, `disable-model-invocation`, `user-invocable`, `allowed-tools`, `disallowed-tools`, `model`, `effort`, `context`, `agent`, `background`, `hooks`, `paths`, `shell`, `metadata`, `license` and `compatibility`.

Her single files in `commands/*.md` are command files, which use the same mechanism as skills. They accept the same fields with two exceptions: `name` and `paths`. When Mei copies a skill's header into a command file, she drops those two. A prompt that needs `paths` has to be a skill.